**Are the two Bedrock model lists interchangeable?**

*I've been treating Amazon Bedrock and bedrock-runtime as identical for compaction. We want Claude Sonnet 4.6 on Amazon Bedrock.*

They aren't identical, and Claude Sonnet 4.6 is one of the gaps. Threshold compaction, which summarizes older context at a token trigger, has a shorter list on Amazon Bedrock than on Amazon Bedrock (bedrock-runtime). On Amazon Bedrock (Messages API, beta) the listed models are Claude Opus 5.5, 5, 4.8 and 4.7; Claude Sonnet 5.5 and 5; Claude Haiku 5.5; Claude Fable 5.1 and 5; and Claude Mythos 5.1 and 5.

Six models listed for bedrock-runtime are absent from it: Claude Opus 5.6, Claude Opus 4.6, Claude Sonnet 5.6, Claude Sonnet 4.6, Claude Fable 5.2 and Claude Mythos 5.2.